# Runbook: gathering evidence for a Claude Desktop problem on Claude for Government

Use this runbook when Claude Desktop, connected to Claude for Government, misbehaves and the cause isn't obvious from the screen.

**Step 1: Open the log.** The app writes `main.log` to a location that depends on the operating system.

| Platform | Path |
| - | - |
| Windows | `%LOCALAPPDATA%\Claude-3p\logs\main.log` |
| macOS | `~/Library/Logs/Claude-3p/main.log` |
| Linux | `~/.config/Claude-3p/logs/main.log` |
| Linux, until the app is configured | `~/.config/Claude/logs/main.log` |

**Step 2: Check whether the agency's network is responsible.** If the **Web Search** connector won't connect, `main.log` holds every failed attempt, including any block page that the network sent back. When a firewall or secure web gateway is blocking the connection, ask the network team to allow that traffic to the Claude for Government host for the affected users. Afterward, the user restarts the app or selects **Connect** next to **Web Search**.

**Step 3: Check whether portal settings are responsible.** Frequent sign-in requests can come from session rules. A session ends after the inactivity period in **Session idle timeout**, on reaching **Maximum session length** where one is set, or when the user or an administrator signs it out. An open app doesn't keep the session alive on its own. A tenant administrator or organization owner can review both settings on the portal's Config page.

**Step 4: Escalate.** For a problem that remains, run Claude Desktop's diagnostic report. It produces a bundle that you can send to your Anthropic representative. Review the bundle before you send it.